**Reading and changing a Zoom webinar's live stream**

Changing the status of a webinar's live stream calls for `PATCH /webinars/{webinarId}/livestream/status`, which the Zoom Meetings API names `webinarLiveStreamStatusUpdate`. The stream itself sits one level up, at `/webinars/{webinarId}/livestream`. A GET there returns the live stream details under the operation ID `getWebinarLiveStreamDetails`, and a PATCH there updates the stream as `webinarLiveStreamUpdate`. All three endpoints are found under the Webinars tag of the Meetings reference in the partner-built Zoom plugin, in Anthropic's knowledge-work-plugins repository.